A team lead planned a migration in detail, yet halfway through the build a surprise in the code made the whole approach look wrong. She asks what limited the result.

One practitioner's answer appeared in "A field guide to Claude Fable 5" on July 6, 2026. The author wrote: "Claude Fable is the first model where I find the quality of the work is bottlenecked by my ability to clarify its unknowns." Unknowns here are the gaps between what Claude is given and the real conditions of the work.

The author also warned that planning ahead isn't always enough, for two reasons. Unknowns can turn up deep in implementation, and they can show that the problem should be solved in a different way altogether. For the team lead, the midway surprise fits the author's account of working with Claude Fable 5.